**Q: LLM gateway is running. Which env vars point Claude Code at it?**

Claude Code has five base URL environment variables for configuring an LLM gateway, the service that sits between Claude Code and the cloud provider to handle authentication and routing:

- `ANTHROPIC_BASE_URL`
- `ANTHROPIC_BEDROCK_BASE_URL`
- `ANTHROPIC_AWS_BASE_URL`
- `ANTHROPIC_VERTEX_BASE_URL`
- `ANTHROPIC_FOUNDRY_BASE_URL`

Routing Amazon Bedrock, Microsoft Foundry, or Google Cloud's Agent Platform (formerly Vertex AI) through a gateway uses per-provider environment variables. `HTTPS_PROXY` and `HTTP_PROXY` belong to a different configuration, the corporate proxy, which you can use alongside the gateway. After setting the variable, run `/status` in Claude Code and check the provider and base URL that the session reports.